**Replies that land before the summary does**

A user may ask two more questions, and Claude may answer both, before a requested summary is ready. Those exchanges survive the swap and follow the compaction block in the history. If the application returns their thinking blocks to a model with preserved thinking, validity is conditional: once the conditions for kept thinking stop being met, that thinking is no longer valid. Exchanges of this kind are called kept turns. They arise in background compaction (async compaction), which the Claude Messages API offers in beta on select models through the `compact-2026-09-04` header.